A failed step in a protocol-generation run leaves the decision with the user. Claude is told to show the error message produced by that step's subskill (the instruction file for the step) and then put one question: "Retry step? (Yes/No)". With Yes the same step runs again, while No ends the orchestrating workflow once the current state has been saved. This handling of steps that fail or return an error is set out in the clinical-trial-protocol-skill, part of the anthropics/life-sciences repository on GitHub.